"Stop overthinking this" appears in capital letters in one prompt of a moving company's quote tool, and "think much harder" appears in another. The first prompt pulls street addresses from emails; the second checks whether an inventory fits a truck. The developer wants a real setting for how much reasoning each step gets.

On Claude Haiku 5.5 (`claude-haiku-5-5`), that setting is the `effort` parameter. The model uses adaptive thinking, which is on by default: Claude Haiku 5.5 decides when to think and for how long, and `effort` steers how deep that thinking goes. When the parameter is not set, the Claude API uses `medium` for this model. The developer can give the address step and the truck step different `effort` values. Thinking effort is also one of the things that actual latency depends on, alongside prompt length and output length.